**Q: Are there unanswered calls I should simply ignore after reconnecting?**

Two kinds, both decided by the thread that made the call. In a Claude Managed Agents session with async tools (beta, header `managed-agents-2026-04-01`), drop every call from a `terminated` thread, because that thread accepts no further input.

Also drop calls from an idle thread whose latest `session.thread_status_idle` event has `retries_exhausted`. The server closes those calls when the thread next runs. To tell which idle event belongs to which thread, match on `session_thread_id`. The field is `sessionThreadId` in Java, `sessionThreadID` in PHP, and `SessionThreadID` in C# and Go. Only the latest idle event for the thread counts for this check.